# Specification Enhancement Proposals in the Model Context Protocol

The Model Context Protocol (MCP) project uses a formal document called a Specification Enhancement Proposal, or SEP, to propose protocol features and process changes. A SEP is a design document: it specifies a feature or a process and explains the reasoning behind it. Writing the text is only part of the author's job. The author is also responsible for building consensus around the proposal and for recording dissenting opinions. The SEP process governs its own evolution as well, since any change to it requires a Process SEP.

Every SEP has one of four types:

| Type | What it covers |
| - | - |
| Standards Track | A new protocol feature or implementation, or an interoperability standard supported outside the core specification |
| Informational | A design issue or guidance for the community, introducing no new feature |
| Process | A process surrounding MCP, or a change to such a process |
| Extensions Track | A protocol extension |

Formal review begins only after a group has agreed to sponsor the proposal. Two kinds of group can sponsor a SEP: a working group, or the Core Maintainer group. Most proposals start with a working group. Core Maintainer sponsorship is the exception, and its usual case is a proposal that comes from the Core Maintainers directly.

Timing and focus also matter. The MCP roadmap sets out the project's current priority areas, and a SEP that falls outside them faces a longer queue and a higher bar. An author therefore checks the roadmap first, before drafting anything.